**`installationPreference` in Claude Desktop on 3P**

`installationPreference` is a field in a plugin's manifest, the `.claude-plugin/plugin.json` file. For plugins that an administrator places in `org-plugins/`, the system-wide folder from which Claude Desktop on 3P loads organization plugins, this field decides whether the plugin installs automatically for every user. Setting it to `"auto_install"` or `"required"` triggers automatic installation, while the default, `"available"`, leaves installation to each user.

```json
{
  "name": "code-reviewer",
  "version": "1.0.0",
  "description": "Internal code review assistant",
  "installationPreference": "required"
}
```